On a real-estate research app, the agent asks for a slow property valuation and a quick tax lookup. The TypeScript client awaits each tool inside its stream loop, so the quick lookup sits behind the slow one. Worse, a single failed attempt to send a result back ends the whole loop.

The Claude Managed Agents reference custom tool loop for TypeScript, Anthropic's example client for tools that the developer's code runs, addresses both symptoms. It answers multiple calls side by side, and it retries failed event sends. It starts from a client configured for retries:

```typescript
const sessions = client.withOptions({ maxRetries: 10 }).beta.sessions;
```

Its send helper also waits 10 seconds and tries again on status 408, 409, 429, 500 and above, or an API error with no status. It throws on 401 and 403, and drops other refused sends. The loop requires `@anthropic-ai/sdk` 1.19.0 or later.